Students practicing for debate tournaments spar with Claude in fast rounds. When the app condenses a long match, two things go wrong: the exact wording of the latest rebuttals is lost, and the student waits while the summary is produced.

The app runs the basic loop of on-demand compaction (beta, header `compact-2026-09-04`): send the conversation with the `compaction` parameter, then continue from the returned block. Two variations change how that loop runs. "Compaction that keeps recent turns" preserves the last turns word for word, which protects the rebuttals. "Compaction in the background" lets the conversation carry on while the summary is being written, which removes the pause. The two can be combined, so the debate app can adopt both.

If the app also sends thinking blocks back to Claude, using either variation brings in a further topic to handle: compaction and preserved thinking.